`setMcpServers()` is an Agent SDK method that validates each `McpServerConfig` it receives. It can report these errors:

- `"command" must be a non-empty string`
- `"args" must be an array of strings`
- `A remote server needs a "url" string`
- `A "url" needs "type": "http" or "sse"`
- `Unsupported "type"`

Each message names the field of the MCP server configuration that failed the check.